**Q: How does `/analyze-swap-curve` strip inflation out of the swap rates?**

It subtracts the inflation breakeven from the nominal rate. In the LSEG Financial Analytics Plugin, the command's fifth step, "Decompose Real Rates", calls the `inflation_curve` tool for the chosen currency in two stages: search first, then calculate. With the breakevens in hand, it computes a real rate at each tenor on the curve:

```
real swap rate = nominal swap rate minus inflation breakeven
```

The nominal swap rates come from the earlier `ir_swap` pricing step. The resulting real rate decomposition is one of the items that the command presents in its final output.